**I'm new to this and my app has no sign-in yet. Can Ory's Claude Code plugin help me get login and sign-up working?**

Yes, that is the job of the ory-auth-setup skill in the Ory Agent Plugin for Claude Code. The skill sets up a complete authentication system using Ory Network, with Ory Elements serving as the UI layer. According to its description, ory-auth-setup is meant to be used whenever a user wants to add features such as login, registration, account recovery or email verification. An app that needs both sign-in and sign-up falls within those stated uses, since login and registration are both named.